An auction house's lot-pricing assistant logs "approved by specialist" whenever a reserve-price change goes through. The developer writes that label each time the Python client sees a processed approval event in the Claude Managed Agents (beta) session.

That label claims more than the event proves. The event is `user.tool_confirmation`, the allow-or-deny answer to a paused tool call:

```python
{
    "type": "user.tool_confirmation",
    "tool_use_id": call.id,
    "result": "allow",
}
```

A processed confirmation does not show that a human sent it. A script able to use an API key, a Claude API access token or a self-hosted worker's cloud credentials can send one and approve its own call. The fix is to keep those three kinds of credential out of the script's reach. Where that is impossible, the client records the specialist's answer before sending it and runs a call marked `ask` only if that record allows it.